The **orgs** folder of the standalone Claude Science app (`~/.claude-science/orgs` on Mac or Linux) stores each version of a file as a separate file, named like `v1a2b3c4d_Figure2.png`. Names there leave out accented and non-English letters, and a file renamed in the app may still have its old name. If a name search finds nothing, search by extension:

```
find ~/.claude-science/orgs -iname "*.csv"
```

Copy the files you need. Don't move, rename, or edit the originals, so that you can still add them to Claude.